**A three-part format for math misconceptions**

*What students do* / *Why it happens* / *Teacher move* is the format prescribed for each anticipated misconception in a math plan, and a plan includes two or three of them. The same part of the plan briefly defines between three and five key terms. Both requirements belong to the "Vocabulary & anticipated challenges" section, which Anthropic's `k12-lesson-plan-creation` skill (k12-teacher-skills repository) sets out in its math reference file.